**A user complained about a strange reply from our Claude chatbot on Amazon Bedrock, and I have no copy of the exchange. Do I need to build my own recorder for prompts and responses?**

Bedrock already has one. Its invocation logging service lets you log the prompts you send to Claude and the completions that come back. Once it's on, you can look up exchanges like the one your user reported. You do have to turn it on yourself. Enabling it doesn't give Anthropic or AWS any access to your content. For retention, Anthropic recommends logging on at least a 30-day rolling basis. AWS describes the service under model invocation logging in the Amazon Bedrock user guide.